A hobbyist developer who hikes on weekends wants one working example that shows several hosted-agent features together, instead of four separate toy scripts. The road trip planner quickstart fits that goal. It lives at `managed-agents/roadtrip-planner` in Anthropic's `anthropics/claude-quickstarts` GitHub repository, and it is a Next.js chat built directly on a Claude Managed Agents session. Managed Agents are agents that Anthropic runs, with server-side sessions, sandboxed tools and an event stream. In this app, the agent plans road trips around any US national park.

Four API features appear on one screen: streaming the turn live with `event_deltas`, injecting vault credentials at a chosen request location with `injection_location`, overriding agent settings per session with `agent_with_overrides`, and handing a draft plan to a second agent through a `multiagent` coordinator.